A desktop code editor offers users a dropdown of Claude models. Its developer wants the "let the assistant edit my files" switch enabled only for models that can do it.

The switch relies on Claude Platform's text editor tool, through which Claude views and modifies files using commands that the editor runs. These models support it:

- `claude-fable-5-2`, `claude-fable-5-1`, `claude-fable-5`
- `claude-mythos-5-2`, `claude-mythos-5-1`, `claude-mythos-5`, `claude-mythos-preview`
- `claude-opus-5-6`, `claude-opus-5-5`, `claude-opus-5`, `claude-opus-4-8`, `claude-opus-4-7`, `claude-opus-4-6`, `claude-opus-4-5-20251101`
- `claude-sonnet-5-6`, `claude-sonnet-5-5`, `claude-sonnet-5`, `claude-sonnet-4-6`
- `claude-haiku-5-5`, `claude-haiku-4-5-20251001`

The developer can store these twenty IDs as an allowlist. When the selected model appears on it, the editor adds `str_replace_based_edit_tool` to the `tools` array of the Messages API request. Two IDs carry date suffixes that the allowlist should keep: `claude-haiku-4-5-20251001` and `claude-opus-4-5-20251101`.